**Gray text keeps appearing in my prompt box after Claude answers. I assumed it was a free placeholder hint, but it seems oddly specific to my work. What is it?**

That's a suggested next prompt, and it isn't free. In the Code tab of Claude Desktop, a suggestion can appear in gray once Claude has replied. It looks specific because Claude Code writes each one from your conversation, using a short background request. That request counts toward your plan's usage limits or your API costs.

The suggestion is displayed only under two conditions: the prompt box is empty, and no files are attached. Typing something or attaching a file means you won't see it.